For years a medical writer has started each new protocol by copying the last one and pasting in passages from internal reports on the drug. He wonders whether an AI assistant would ignore those reports and produce generic text.

Drafting with Claude starts from the same material he uses. Most of a clinical trial protocol comes from the company's own documents and prior clinical data on the drug, so Claude can draft from those files once he attaches them. Similar trials and FDA guidance serve as references alongside them.

In practice he attaches the internal documents, the prior clinical data and all preclinical data, including toxicology, with personal health information left out. He then asks Claude to draft the protocol "from the attached files." The result still needs clinical, regulatory and legal review.